Scholar Gateway, Wiley's Beta connector for scientific research, is added to an organization on a Claude Team or Enterprise plan by an organization owner. The owner follows four steps:

1. Go to Admin settings > Connectors.
2. Click "Browse connectors".
3. Click "Scholar Gateway".
4. Click "Add to your team".

Access to the integration also requires a Wiley subscription that allows AI access.